**Three Zoom web meeting failures and their fixes**

Callbacks that never fire in an embedded Zoom web meeting point to call order: `inMeetingServiceListener` must come after a successful init. Video that never reaches HD calls for two checks, namely whether the browser supports it and whether the headers that enable SharedArrayBuffer are set (`Cross-Origin-Opener-Policy: same-origin` and `Cross-Origin-Embedder-Policy: require-corp`). A join rejected with a signature error means verifying how the signature is generated and inspecting the format of the sdkKey. These fixes for the Zoom Meeting SDK for Web come from the troubleshooting table of the zoom-meeting-sdk-web skill in the partner-built Zoom plugin.